**Somebody who isn't on our scan project resolved a finding. How did they have permission?**

Read `access_via` on the `claude_security_finding_updated` activity in the Compliance API feed (`GET /v1/compliance/activities`). It says how the actor was authorized to change the Claude Security finding:

- `"owner"`: the scan project's owner.
- `"member"`: an individually added member.
- `"organization_share"`: the project is shared with the actor's organization.
- `"organization_admin"`: an administrator of the organization's security scanning.
- `"organization_capability"`: one of the organization's all-projects capabilities, such as "Manage all projects", which apply to every project in their workspace.
- `"unspecified"`: also a possible value.

The field is absent when an automated process made the change or no project relationship was involved. Events recorded before the field was introduced omit it too.